**I'm new to the claude-for-legal corporate-legal plugin. When it creates a file describing a matter, what goes in it?**

That file is `matter.md`, and the matter-workspace skill supplies a template for it. At the very top sits a work-product header, which varies with your role; it follows the plugin config's `## Outputs` and the `## Who's using this` entry in the practice-level CLAUDE.md. Below the title come four fields, the first being the slug (the matter's folder name):

```markdown
**Slug:** [slug]
**Opened:** [YYYY-MM-DD]
**Status:** active
**Confidentiality:** [standard / heightened / clean-team]
```

Six sections follow in order: Parties (client and counterparty), Matter type, Key facts (2–5 sentences), Matter-specific overrides, Related matters, and Notes on confidentiality.